**Freeing your terminal while a Claude Code session keeps working**

When you need the terminal back but want the session to continue, detach it as a background agent with `/background` or its short form `/bg`. Any text you put after the command goes to Claude as a final instruction before detaching, and `claude agents` lets you monitor the detached session. If you'd rather keep the present session running and send a copy of the conversation into a new background session, the right command is `/fork`.